**Code review: a team script that registers MCP servers with Claude Code**

The script under review adds two Model Context Protocol (MCP) servers to Claude Code:

```bash
claude mcp add --transport sse private-api https://api.company.com/sse \
  --header "X-API-Key: your-key-here"

claude mcp add --env AIRTABLE_API_KEY=YOUR_KEY airtable \
  -- npx -y airtable-mcp-server
```

**Comment 1, on the `--transport sse` command.** The syntax is valid: `claude mcp add --transport sse <name> <url>`, with `--header` carrying the authentication header. The concern is the transport. Server-Sent Events (SSE) is deprecated, so please check whether this service has an HTTP server and use that one if it does.

**Comment 2, if the service is SSE-only.** The right command depends on the versions the team runs. From Claude Code v2.1.265 onward, `claude mcp add --transport http <name> <url>` covers this case, because Claude Code tries HTTP and switches to SSE when the server doesn't accept it. Earlier versions lack that switch. Keep `--transport sse` if anyone is on an older release, or if connecting over SSE directly is the intent.

**Comment 3, on the Airtable command (blocking).** This line fails as written. The `--env` option accepts several `KEY=value` pairs, so the CLI reads `airtable` as another pair and rejects it. At least one other option has to sit between `--env` and the server name. Airtable's server runs locally over stdio, which makes `--transport stdio` a natural choice:

```bash
claude mcp add --env AIRTABLE_API_KEY=YOUR_KEY --transport stdio airtable \
  -- npx -y airtable-mcp-server
```

The review can be approved once comment 3 is fixed and the version question in comment 2 is answered.